AWS EKS, Google Cloud GKE and Azure AKS each have a provider-managed issuer URL for Claude API Workload Identity Federation (WIF), and each has its own cloud provider guide showing where to find it. The underlying mechanism is not specific to those clouds. A projected service account token, with the cluster API server acting as OIDC issuer, is native to Kubernetes and used by every distribution. Any other distribution or managed provider follows the general Kubernetes setup and registers the issuer URL that the cluster reports.